**Searching the event log for scripts that aren't there**

A newsroom's fact-checking agent runs on Claude Managed Agents, newly set up to keep answering editors while archive searches run. The developer knows that the agent now writes short scripts to call its tools and plans a debug panel that displays them. The event log contains none.

This is how async tools (beta, select models, header `managed-agents-2026-04-01`) behave: no event shows a script or its output. A call that runs emits the same types of events as in any other session, so the panel has no new tool event types to parse.

What differs is the order. Events from the agent's other work, such as a reply to an editor, can come between a call and its result. The panel shouldn't assume that a result immediately follows its call.